**Why the first reply contains no fix**

A prompt such as "There's a syntax error in my primes.py file. Can you help me fix it?" names a file without including its code. In an example run on the Claude Messages API, `claude-opus-5-6` answers with a short text block saying that it will look at the file, plus a `tool_use` block requesting it, and `stop_reason` is `"tool_use"`. The edit follows in a later response, after the contents have come back and the model has found the error. These two steps are the `view` and `str_replace` commands of the text editor tool, `str_replace_based_edit_tool`.